**As a Skill grows: moving material out of `SKILL.md`**

Most Agent Skills begin as one `SKILL.md` file, which holds the Skill's metadata and main instructions. As the content grows, parts of it can move into separate files. This is progressive disclosure: `SKILL.md` links to other files, and Claude opens them only when the task requires it. Anthropic describes three patterns for it: a high-level guide with references, domain-specific organization, and conditional details.

The `pdf-processing` example shows the high-level guide. Text extraction with pdfplumber stays inline, and deeper material sits behind three links:

````markdown
## Quick start

Extract text with pdfplumber:
```python
import pdfplumber
with pdfplumber.open("file.pdf") as pdf:
    text = pdf.pages[0].extract_text()
```

## Advanced features

**Form filling**: See [FORMS.md](FORMS.md) for complete guide
**API reference**: See [REFERENCE.md](REFERENCE.md) for all methods
**Examples**: See [EXAMPLES.md](EXAMPLES.md) for common patterns
````

Claude leaves these three files unloaded until it needs one of them.

Conditional details follow the same idea feature by feature. Anthropic's DOCX Skill says to create new documents with docx-js, pointing to `DOCX-JS.md`, and to make simple edits by changing the XML directly. `REDLINING.md` covers tracked changes and `OOXML.md` covers OOXML details, and Claude reads either one only if the user needs that feature.

One rule constrains all this splitting. Each reference file should hang directly off `SKILL.md`, one level deep. When Claude reaches a file through another referenced file, it might only preview it with a command such as `head -100` and come away with incomplete information.